A public library's kiosk assistant should open only the book pages returned by its catalog lookup. Visitors sometimes type in unrelated links, so the developer strips addresses from their messages with a regular expression that misses some formats.

The web fetch tool's optional `url_sources` parameter handles this in the Messages API tool definition. Web fetch opens only URLs that appeared earlier in an allowed source, and `url_sources` can turn off any of the three sources or limit tool results to certain tools. Its keys are `user_input`, `client_tool_results` and `server_tool_results`, and each defaults to `{"type": "all"}`.

```json
{
  "type": "web_fetch_20260318",
  "name": "web_fetch",
  "url_sources": {
    "user_input": { "type": "none" },
    "server_tool_results": { "type": "none" }
  }
}
```

Because `client_tool_results` is omitted, catalog links stay fetchable. A link typed only by a visitor returns `url_not_in_prior_context`. The parameter works with `web_fetch_20250910`, `web_fetch_20260209`, `web_fetch_20260309` and `web_fetch_20260318`.